Claude Mythos 5 has a single effort listing among the AWS platforms: the Messages API on Amazon Bedrock. Effort is the parameter that controls how many tokens the model spends when responding. The effort lists for Managed Agents on Amazon Bedrock, for Amazon Bedrock (bedrock-runtime) and for Claude Platform on AWS do not contain Claude Mythos 5.